**Note: What a Shared Claude Code Session Says About the Person Who Shared It**

Code and command output are not the only things in a shared Claude Code cloud or Remote Control session. The link also tells recipients several things about the sharer.

**Identity.** The shared session carries your display name. On a Max, Ultra or Pro plan you can hide it: on claude.ai, open **Settings > Privacy**, find **Shared Code sessions**, click **Manage**, and turn off **Show your name**. The toggle **Require repository access to view your shared sessions** for those plans is reached the same way.

**Tooling.** Recipients can work out part of your setup from the transcript. The names of connectors that Claude used are visible. So are the names and descriptions of any connectors, skills and plugins that Claude looked up. A lookup is enough to put a plugin's name and description in front of a recipient.

**Ongoing activity.** The share follows the session forward in time. If you send a link in the morning and continue prompting in the afternoon, recipients see the afternoon's messages too, until you stop sharing. A review done before sharing covers only what existed at that point.

**The limits of automatic blocking.** The server prevents sharing in some cases, but that is not a guarantee about the sessions it accepts. A session that shares successfully can still contain sensitive content. When a session holds something recipients shouldn't see, the right visibility is **Private**.